**Authenticating an Agent SDK run that uses a temp config directory**

Moving a Claude Agent SDK run into a temp config directory, which avoids a leftover local transcript when a session store is attached, means the run needs its own authentication. An API key works through `ANTHROPIC_API_KEY` in `env`. Someone running the agent themselves under their own Claude subscription can put a long-lived `claude setup-token` token in `CLAUDE_CODE_OAUTH_TOKEN` instead. File-based sign-in, like OAuth credentials or a user `settings.json` with `apiKeyHelper`, works once those files are copied over. Without one of these, a claude.ai login or user-level `apiKeyHelper` under a temp `CLAUDE_CONFIG_DIR` fails with `Not logged in`.